A troubleshooting assistant for factory technicians has asked Claude on Amazon Bedrock to condense a shift-long conversation. The summary arrived, and the developer now wonders whether the beta flag was needed only for that single call.

It is needed afterwards too. The feature is compaction on demand, in beta on the `bedrock-runtime` endpoint for supported models and reached through the InvokeModel API. A request that asks for a summary gets a response holding one `compaction` content block. The assistant continues the conversation from that block.

Every later request that includes the `compaction` block must also send the `compact-2026-09-04` beta through InvokeModel, in the same way as the summary request did. For the technician's assistant, the rule is tied to the request's contents: whenever the block is being sent, the beta goes with it, on the next turn and on any turn after.